**Sizing a trial whose primary endpoint is a mean change**

A trial measured by something like mean change from baseline in systolic blood pressure has a continuous endpoint, so its sample size depends on an expected difference between groups and an expected standard deviation. In Step 4 of the clinical-trial-protocol skill (anthropics/healthcare on GitHub), those two numbers become the `--effect-size` and `--std-dev` arguments of `scripts/sample_size_calculator.py`, called in continuous mode with results saved to `waypoints/02_sample_size_calculation.json`:

```bash
python scripts/sample_size_calculator.py \
  --type continuous \
  --effect-size [user provided value] \
  --std-dev [user provided value] \
  --alpha [user provided or 0.05] \
  --power [user provided or 0.80] \
  --dropout [user provided or 0.15] \
  --design [superiority or noninferiority] \
  --output waypoints/02_sample_size_calculation.json
```